Short on money after graduation, Owen asks whether he can skip a paid review program and use an AI practice tool alone, ideally one that tells him which topics will appear. The bar-prep-questions skill in the law-student plugin, published in Anthropic's claude-for-legal GitHub repository, declines both roles. It calls itself "supplemental drilling" and says it does not replace a bar prep course, because commercial courses have the full curriculum. On forecasting the exam, its position is: "Nobody can. Study everything." It adds that it won't pass the bar for the student either. What Owen can use it for is extra multiple-choice and essay practice aimed at his weak subjects and bar jurisdiction.